Much of a consultant's week goes to managing supporting records for a client: adding new ones, opening existing ones, reviewing what is on file and clearing out what is stale. He wants to know whether each of these steps is reachable from Claude.

In Drata these records are called evidence, and the Drata plugin in the Claude marketplace has six tools for it. Drata_createEvidence creates it, Drata_getEvidence gets it, Drata_listEvidence lists it, and Drata_deleteEvidence deletes it. Two more tools concern evidence artifacts: Drata_listEvidenceArtifacts and Drata_deleteEvidenceArtifact. Each of the consultant's four steps therefore has a tool with a matching verb. Evidence is one of the areas whose full lifecycle Drata's MCP (Model Context Protocol) server covers, according to the listing, and these six tools make up a quarter of the plugin's 24.